**Q: Our unit tests import internal modules all over the place. With the Claude Code Migration Kit, how will we know the ported code is correct?**

You need what the kit calls a judge, and you need it before Step 1. The README puts it as "No judge, no exit condition." An existing test suite counts as the judge if it hits the public surface or already lives in a third language, and it is then carried into Step 6, where behavior is matched.

Tests that import internals that die with the old language don't qualify. In that case, run `prompts/00b-judge-setup.md` to build a portable parity harness. Validate the harness against both the original code and deliberately broken code before any translation starts.